Professionals of all kinds juggle many decisions a day, and Anthropic expects them to get the most use from its proactive agent app. The intended users are professionals and small business owners carrying more than they can keep track of. The company's stated aims are to help them choose where their time and energy go and to make space for ambitious projects. The app built for that audience is Claude Duet.